Error monitoring catches only one of the two ID mistakes possible with Enterprise Frontier Safeguards (EFS) on Amazon Bedrock. The visible one is a missing or mismatched user profile, the record that identifies an end customer to Anthropic; it produces a 400 error. The invisible one is a Claude request with no project named, which can succeed without EFS and report nothing. The rule for platforms covers both cases: name the end customer's project together with its linked profile, and use the project Region's `bedrock-runtime` endpoint.